**Sunday is 0 in PostgreSQL and 1 in BigQuery**

Sunday gets the number 0 from PostgreSQL's `EXTRACT(DOW FROM created_at)` but the number 1 from BigQuery's `EXTRACT(DAYOFWEEK FROM created_at)`, so the two expressions do not return matching values. Other warehouses use other syntax for the weekday: Redshift calls `DATE_PART('dow', created_at)`, and Snowflake calls `DAYOFWEEK(created_at)`. All four expressions, and the two Sunday values, are recorded in sql-queries, the SQL skill of Anthropic's Data Analyst plugin in anthropics/knowledge-work-plugins.